**Q: What's the story about Claude finding 29 bugs in Michael Carpenter's Twilio codebase?**

Carpenter, a Twilio Director of Product, told it to Anthropic while describing his Feature Factory project, built with Claude Code. Early on, a Twilio function was throwing errors. He found the bug, a response body passed as an object instead of a string, which crashes the serverless runtime, and he fixed it. The alerts kept firing, because a second, unrelated bug produced the same error code.

Once both root causes were understood, Claude searched the entire codebase with a single regex and in seconds found 29 more instances of the same pattern across different files, all latent bugs. Carpenter said a human would have fixed the one failing function and moved on. His account doesn't name the Claude model version.